**The model I use lists `xhigh` and `max` among its effort levels, so my Claude API code can send them, right?**

Only if the `thinking` setting your code sends allows it. The usable values of `output_config.effort` depend on the model and the `thinking` configuration together, and some `thinking` settings cause the top effort levels to be rejected with a 400. A model's list of effort levels therefore tells you only part of the story. Before comparing levels, find the `thinking` setting in your requests, read everything documented about thinking and effort for that model, and test only the levels accepted in that combination.